**`does not contain scopes` (Zoom REST API error)**

`does not contain scopes` is Zoom error text that concerns scopes, the permissions attached to an access token. The Zoom plugin's REST API troubleshooting guide, `common-issues.md`, prescribes adding the scopes in Marketplace and re-authorizing users, with the re-authorization step marked as applying to User OAuth. This guide belongs to the partner-built Zoom plugin for Claude, which Anthropic's knowledge-work-plugins GitHub repository holds under `partner-built/zoom-plugin`.